# Handing an on-demand Claude Code runner its starting secret

With on-demand self-hosted Claude Code runners behind the self-hosted Agent Proxy (public beta), an orchestrator calls your `spawn-runner` hook to start each runner. The runner needs a starting secret, which it reads from a file whose path you pass with `--environment-secret-file`. The orchestrator deletes the file named in `CLAUDE_RUNNER_WORK_ORDER_FILE` when the hook exits, so the hook has to copy it first.

## In Kubernetes

1. Create the runner's Job.
2. Generate a Secret manifest from the file without creating anything yet:

   ```bash
   kubectl create secret generic <name> \
     --from-file=environment-secret=<file> \
     --dry-run=client -o json
   ```

3. Add the Job to the manifest's `ownerReferences`. The owner must be in place before the Secret is created.
4. Pipe the edited manifest to this command:

   ```bash
   kubectl -n claude-runners create -f -
   ```

Because the Job owns the Secret, Kubernetes deletes the two together.

Seeing the Job in the cluster does not prove that a runner started. When its pod is refused, for example under the `restricted` Pod Security Standard, the Job still appears as created. If no runner comes up, list the failed creations:

```bash
kubectl -n claude-runners get events --field-selector reason=FailedCreate
```

## On VMs

An on-demand VM should receive the secret through your platform's secret delivery. Do not place it in the VM's user data or in its instance metadata, and inspect the user data afterward to confirm that it holds no secret.

On either platform, the secret itself never belongs in a command's arguments, encoded or not. A file path in the arguments is fine.